A warehouse inventory vendor moves its MCP server to a new address and issues a new OAuth client ID. The developer of a restocking agent plans to edit those two values on each customer's stored login.

Claude Managed Agents (beta) does not allow that edit. Stored logins are credentials in vaults, the per-user collections attached to sessions, and their structural fields are locked after creation. The four locked fields are `mcp_server_url`, `secret_name`, `token_endpoint` and `client_id`.

To change any of them, archive the credential and create a new one. Archiving is done with `POST /v1/vaults/{id}/credentials/{cred_id}/archive`. It purges the secret payload, leaves the credential's key (`mcp_server_url` or `secret_name`) visible, and frees that key for a replacement. The new credential then carries the new address and client ID. Rotating only the secret value needs no such replacement, because secret values can be updated in place.